**Building a pipeline on Claude Managed Agents that collects the agent's output files. Can I treat "session is idle" as the signal that everything is ready to fetch?**

Not reliably. Files the agent writes to `/mnt/session/outputs/` show up in the session-scoped Files API list shortly after the agent finishes writing them, and that can be a few seconds after the session goes idle. The dependable signal is the listing itself: once a file appears there, its upload is complete.

Have the pipeline check for the file it expects, and list again after a short delay if it's missing. The Python call to repeat is:

```python
files = client.beta.files.list(
    scope_id="sesn_abc123",
    betas=["managed-agents-2026-04-01"],
)
```

Claude Managed Agents is in beta, and the `scope_id` filter requires that beta header.